Two places run the vendor-matching code of a wedding-planning service: the developer's terminal, and a job runner that hands credentials to the program as plain values. He has written a helper that reads the shell setting himself and passes it along every time.

The `voyageai` Python package, Voyage AI's official client for embeddings (vectors that represent text meaning), handles both cases. In the terminal, he exports the model API key from MongoDB Atlas under the name `VOYAGE_API_KEY`:

```bash
export VOYAGE_API_KEY="<your model API key>"
```

A client built with no arguments uses that variable automatically, so the helper can go. In the job runner, the `api_key` argument supplies the key in code instead:

```python
import voyageai

vo = voyageai.Client()
# or
vo = voyageai.Client(api_key="<your model API key>")
```

An Atlas model API key needs `voyageai` version 0.3.7 or later.